**Q: Leftovers from a failed setup Job won't leave the namespace. Compromised MCP tunnel, Claude Enterprise, Argo CD, Secrets already deleted. Fix?**

Remove the Job together with its objects, which all carry the name `mcp-tunnel-setup`:

```bash
kubectl delete job,sa,role,rolebinding,netpol -n mcp-tunnel \
  --field-selector metadata.name=mcp-tunnel-setup
```

The command is the Helm instruction for a failed setup Job or its pods that remain after the Secrets are deleted, and Argo CD installs follow it too. With Argo CD, an object can still stay afterward. In that case, remove its `argocd.argoproj.io/hook-finalizer` finalizer, for example with `kubectl edit`. For an install with another install name, use that name in place of `mcp-tunnel` throughout the command.